**Q: I'm nervous about an AI tool editing our log. Am I right that a ❌ from the privilege-log-review skill doesn't take the privilege claim off the entry?**

Yes, that's how it is written. In the privilege-log-review skill of Anthropic's claude-for-legal litigation-legal plugin, ❌ means "confidently not privileged", and it is only a recommendation. The output records the rationale so the attorney can spot-check the assessment, and the designation stays on the log until the attorney removes it. The instruction to Claude is explicit: "Never produce an entry that silently strips a privilege designation based on the skill's own subjective call." The output's table of recommended removals is labeled "Recorded, not executed", and the attorney must review all ❌ entries before any action.